**`respx`, `pytest-httpx`, `vcrpy`, OpenTelemetry and Sentry on `anthropic` 1.x**

`respx`, `pytest-httpx`, `vcrpy`, OpenTelemetry and Sentry are mocking and instrumentation tools that patch `httpx`. The `anthropic` Python SDK 1.x sends its Claude API requests through `httpx2`, the maintained fork of `httpx`, so a project that uses these `httpx`-patching tools has to cover them with the alias when it upgrades. The call belongs at the top of an application entry point.

```python
import httpx2

httpx2.alias_httpx()
```